Payroll history and paystubs held in Justworks are reachable from Claude through four tools. Payrolls themselves are the subject of `list_payrolls`. Two tools carry a payroll ID in their names, `list_paystubs_by_payroll_id` and `list_fees_by_payroll_id`, and `get_paystub_by_id` names a single paystub. The Claude marketplace listing that supplies this payroll set is the Justworks Official MCP Server.